A sales coordinator notices that Claude Desktop looks bare on her work laptop. The small logos beside connectors and websites are missing, and an interactive panel from a connected tool shows an error.

These symptoms match `disableNonessentialServices`, a managed configuration key of Claude Desktop on 3P (third-party deployments) that the app labels "Block nonessential services". It is a boolean with a default of `false`, supported since version 1.2581.0. When an administrator sets it to `true`, it blocks connector and site icons, hosted previews, MCP Apps widgets, Linux spellcheck, and GitLab and Gerrit status. A blocked widget shows an error, which is what she sees in the panel.

The coordinator should ask her administrator whether the key is on. If the sales team depends on MCP Apps widgets, the administrator needs to leave the key at `false`.